The write tools of Claude's Microsoft 365 connector, which let Claude send email, manage calendar events and update files, need two approvals before members can use them. One comes from a Microsoft Entra administrator, who consents to the updated permission set. The other comes from an admin who turns the tools on for the organization. Members get access only when both steps are complete.